**Keeping a slide deck narration organized page by page**

When `claude-sonnet-5-5` converts a slide deck PDF to text over the Claude API, the prompt can require each page's text to arrive in its own numbered block, with a single enclosing block around all of them. Page 1 gets id 1, page 2 gets id 2, and the numbering continues to the end of the deck. In the Claude Cookbook's prompt the per-page blocks open with `<page_narration id=1>`, `<page_narration id=2>` and so forth, and the wrapper is `<narration>`.